To compare results, a real-estate listing aggregator plans to run one extraction job across several Opus, Sonnet and Haiku models. Each run has to return the same JSON shape, or the comparison script breaks.

Structured outputs, the stable Claude feature that makes a response follow a JSON schema, provides that shape. Within those three families, these model IDs support it:

- **Opus:** `claude-opus-5-6`, `claude-opus-5-5`, `claude-opus-5`, `claude-opus-4-8`, `claude-opus-4-7`, `claude-opus-4-6` and `claude-opus-4-5-20251101`
- **Sonnet:** `claude-sonnet-5-6`, `claude-sonnet-5-5`, `claude-sonnet-5` and `claude-sonnet-4-6`
- **Haiku:** `claude-haiku-5-5` and `claude-haiku-4-5-20251001`

The developer builds the test matrix from these IDs, for instance `claude-opus-5-6` against `claude-sonnet-5-6` and `claude-haiku-5-5`. Two entries carry a date suffix, `claude-opus-4-5-20251101` and `claude-haiku-4-5-20251001`, and belong in the matrix exactly as written.